Rafael maintains backend services at a logistics company whose Claude Code setup runs through a third-party provider. He hits a bug in the VS Code extension, opens the bug report, and assumes that pressing submit will reach Anthropic.

It won't. When the Claude Code VS Code extension runs on a third-party provider, or without Anthropic credentials, submitting a problem report sends nothing to Anthropic. The report dialog tells him this before he starts writing, so he knows up front that no automatic delivery will happen.

With Claude Code v2.1.284 or later, submitting saves the report as a local archive under `~/.claude/feedback-bundles/`. Rafael can then send that archive to his Anthropic account representative or attach it to a support request. Direct sending happens only when signed in to Anthropic on a first-party connection.